Mei-Ling is building an internal tool that first has Claude draft a plan and only later, inside an isolated VM, carries it out with approvals off. She has seen planning sessions in a terminal edit files when bypassing was available, and she worries her scripted runs will do the same.

They won't. Claude Code's plan mode, meant for exploring a codebase before changing it, keeps its blocks wherever Claude Code runs without an interactive terminal. That includes non-interactive runs with `-p`, Agent SDK sessions, and conversations in the VS Code extension's chat panel. In those places, `--allow-dangerously-skip-permissions` makes `bypassPermissions` selectable later, which suits her second stage. The behavior she saw is specific to interactive terminal sessions with bypass permissions available. `bypassPermissions` should only be used in isolated environments without internet access.